**Our identity provider is picky: extra fields, a custom header, multipart bodies. Can self-hosted Claude Managed Agents adjust its token request?**

Yes. With the `oauth_exchange` credential supplier for a model gateway, four settings under `inference.credentials.exchange` shape the request that trades the signed assertion for a token:

- `scope` holds the scopes to request, separated by spaces.
- `encoding` is `form` by default, or `multipart`.
- `params` maps up to 16 extra request parameter names to values.
- `headers` maps extra header names to values, with every value quoted.

`params` and `headers` can be set only in the settings file. The names and values below are examples:

```yaml
inference:
  credentials:
    exchange:
      scope: "scope-a scope-b"
      encoding: multipart
      params:
        example_param: "value"
      headers:
        X-Example: "true"
```